**Briefing: What a Finished Zoom SDK Upgrade Plan Contains**

The SDK Upgrade Workflow (Changelog + RSS) belongs to the partner-built Zoom plugin in anthropics/knowledge-work-plugins. This briefing describes what its last step delivers and where the contents come from. A *hop* is one stage of the upgrade.

**The deliverables.** The final upgrade package has five parts: a step-by-step upgrade matrix, a code/config change list for each hop, a map from deprecated items to their replacements, risks and rollback notes, and a final target-state checklist.

**The document format.** The workflow supplies a Markdown output template headed `## Upgrade Plan: <product/platform>`. It opens with the current version, the target version and the source RSS feed. Each hop then lists its release notes, breaking changes and deprecations, required changes and validation. Three sections close the plan: `Deprecated -> Replacement Map`, `Risks` and `Rollback`.

**The feed.** Releases are collected from the Zoom changelog at https://developers.zoom.us/changelog/, the workflow's canonical source. The changelog is filtered to one product and platform, and only the RSS feed for that filtered view is used. If the feed is hard to identify, the RSS icon or link is located on the filtered page and its entries are confirmed to match the same product and platform.

**The change categories.** The workflow sorts each hop's required actions into six categories:

1. Auth/token contract changes
2. API renames/signature changes
3. Initialization/lifecycle changes
4. Event payload/callback changes
5. Build/dependency/runtime requirements
6. Feature removals/deprecations